Some multiagent plans need to branch, loop, or reduce results, and a flat list of subtask strings is all that the Workflow tool takes in the Claude API orchestration mode example. That tool launches parallel subagents while the session-level mode is on. A harness for real workloads typically lets the model write a short program describing the orchestration and executes that program in an isolated interpreter. Such programs are called sandboxed orchestration scripts.